**`S256` code challenge method in Python**

`S256` is the `code_challenge_method` sent with a Linked billing approval (Claude Platform OAuth, beta). The matching `code_challenge` is the SHA-256 digest of the PKCE code verifier, encoded as URL-safe Base64 with trailing `=` characters removed. The verifier is a random secret proving that your back end started the approval. Python's standard library builds it, along with `state`:

```python
import base64
import hashlib
import secrets

state = secrets.token_urlsafe(32)
code_verifier = secrets.token_urlsafe(64)
code_challenge = base64.urlsafe_b64encode(
    hashlib.sha256(code_verifier.encode()).digest()
).rstrip(b"=").decode()
code_challenge_method = "S256"
```